A news publisher runs several Azure services and wants just the headline-drafting one to reach the Claude API. The architect also asks how she would admit a group of services later, and whether to restrict by company directory too.

An Anthropic federation rule, part of Workload Identity Federation (WIF), matches claims in the Microsoft Entra ID token. For v2.0 tokens the options are:

- `oid`, the managed identity's object ID, authorizes one specific managed identity. It is the default and suits the headline service.
- `azp`, the caller's client ID, authorizes every workload that shares one app registration. For a managed identity, `azp` is unique to that identity, so it is equivalent to `oid`.
- `tid`, the tenant ID, adds defense in depth. The issuer URL already pins the tenant.

Whichever she picks, the rule's `audience` field must also equal the token's `aud` exactly.